**I like listing the currently open files inside my tool's `description` so the model stays oriented. Descriptions are only documentation, aren't they?**

For preserved thinking they count. On Claude API models such as Claude Fable 5.2 or Opus 5.5 and later, each `thinking` block's `signature` records the `tools` that produced it, and a description that changes between requests is a re-render. The reasoning is then lost (`drop_block`) or the request fails (`error`).

A live listing like yours is one typical cause. A refreshed token, a date or a version string inside a description does the same. Freeze each tool's description and schema text for the life of the conversation, and send changing information in new messages appended at the end.